Unanswered questions about Claude, whether they arise while picking a model or while making a first Claude API call, can be taken to one of two channels. A person who wants to contact Anthropic's support team goes to support.claude.com. One who would rather ask a community can turn to the Discord community, located at anthropic.com/discord.